Olu is writing test fixtures for code that parses Claude Workspace records. His placeholder values are strings like `"abc123"` everywhere, and reviewers can't tell which identifier is which.

The example response of the Claude API's Get Workspace endpoint (`GET /v1/organizations/workspaces/{workspace_id}`) gives him realistic shapes to copy. There, `type` is `"workspace"`, the Workspace's `id` starts with `wrkspc_`, `external_key_id` starts with `ekey_`, and `user_profile_id` starts with `uprof_`. The `compartment_id` is different: it is a UUID-style string with no such prefix.

```json
{
  "id": "wrkspc_01AbCdEfGhJkLmNpQrStUvWx",
  "compartment_id": "f8a7b6c5-4d3e-4f1a-8b9c-0d1e2f3a4b5c",
  "external_key_id": "ekey_01SDCCSbTxrXDpWc1phhtcfK",
  "type": "workspace",
  "user_profile_id": "uprof_01SDCCSbTxrXDpWc1phhtcfK"
}
```

This excerpt shows five of the example's fields, and Olu models his fixtures on it.